A property-management software vendor is designing a provisioning role that spins up a workspace on Claude Platform on AWS for each new client and points it at an encryption key the company registered earlier. The developer needs the list of permissions for that role.

Attaching a registered customer-managed encryption key (CMEK), an AWS KMS key whose ARN the organization has registered, counts as a workspace operation. Encryption key actions such as `RegisterKey` and `UpdateKey` do not authorize it. The role needs `CreateWorkspace` (`POST /v1/organizations/workspaces`) or `UpdateWorkspace` (`POST /v1/organizations/workspaces/{id}`), and for new workspaces the developer picks the first.

The principal that attaches the key also needs three KMS permissions on that key:

```text
kms:DescribeKey
kms:Encrypt
kms:Decrypt
```

Both parts are required, so the workspace action alone is not enough for the provisioning role.